`/plugin install` is the Claude Code command that installs a plugin directly by name from inside a session. A plugin is an installable bundle of skills, subagents, hooks and MCP server configs. For example:

```
/plugin install github@claude-plugins-official
```

The command does not install right away. It opens the plugin's details first, where the user reviews the plugin and chooses a scope. Claude Code then performs the install and prints a short summary.